**Reference: who can end access to a Claude artifact, and how**

| Goal | Who acts | Action |
|---|---|---|
| Close link or organization-wide access | You, in the artifact | Click "Shared," open the menu beside "Copy link," choose "Only people invited" |
| Remove one added or invited person | You, in the artifact | Open their access level, select "Remove" |
| Disable "Anyone with the link" links (Team, Enterprise) | An owner | Turn off External sharing |
| End sharing from organization settings | Owner or Primary Owner | Organization settings > Artifacts > Published artifacts, then "Stop sharing with [organization name]" or "Delete" |
| Unshare a legacy artifact | Its creator only | No transfer is possible |

Choosing "Only people invited" doesn't remove anyone you added or invited. With no invitees, the menu reads "Only you." Deleting the originating chat may leave sharing active, so delete the artifact itself when you need certainty.

Turning off External sharing is reversible: links stop working until the setting is on again. An artifact that an owner has allowed individually keeps working by link. Owners on Team and Enterprise plans can also remove outside access to single artifacts.

Under Published artifacts, the Owner finds the artifact by name, which is useful after its creator has left. Legacy artifacts, which show "Publish" or "Share & copy link" instead of "Share," are absent from that list. If the creator of one has left the organization, add them back with the same email address so they can unshare it. Enterprise plans have a second option, which is to permanently delete the chat where it was made through the Compliance API.